**First `helm upgrade` failed while restarting autoscaled servers. Retry with or without the overrides?**

*Self-hosted Claude Managed Agents, Kubernetes. I stopped the autoscaled servers for a rollback, ran the command with autoscaling disabled, and it errored out. Also, will the later run disturb the replica count?*

Retry with the overrides still in place. Every attempt at the first run of the server's `helm upgrade` command keeps these options:

```bash
--set server.autoscaling.enabled=false --set server.replicas=2
```

Wait until the servers are ready before removing them. Then run the same command without the two options, and autoscaling is switched back on.

That second run does affect the count: the number of servers briefly drops to one. The same two-run sequence applies after stopping autoscaled servers for an upgrade or a restore.